# Three JSON-RPC error objects in MCP 2026-07-28

The Model Context Protocol (MCP) exchanges JSON-RPC 2.0 messages, and version 2026-07-28 of its specification defines typed error objects for common failures. Three of them describe a message that cannot be read, a message that is not shaped like a request, and a method that is not available.

**`ParseError` (-32700).** The server received invalid JSON and could not parse the JSON text of the message.

```json
{"code": -32700, "message": "Parse error: Invalid JSON"}
```

**`InvalidRequestError` (-32600).** The message is not a valid request object. Its structure breaks the JSON-RPC 2.0 requirements for a request: a required field such as `jsonrpc` or `method` may be absent, or it may hold a value of an invalid type.

**`MethodNotFoundError` (-32601).** The requested method does not exist or is not available. An MCP server sends it when a client invokes a method that the server does not implement. Two situations qualify: the method is genuinely unknown, or it is gated behind a server capability that this server did not advertise.

All three types extend the base `Error` object and override its numeric `code` with one fixed value. `ParseError` shows the pattern:

```ts
interface ParseError {
  message: string;
  data?: unknown;
  code: -32700;
}
```

The `message` string is required and SHOULD be limited to a concise single sentence. The `data` member is optional, and the sender defines what it holds, for example detailed error information or nested errors. The `ParseError` example above omits `data` and is still complete.